For a moving company's quote tool, a Java developer set up one agent to browse the web and another to update bookings, then found that both work with the same files. That is expected in a Claude Managed Agents (beta) multiagent session. The session runs the lead agent, which names the fetcher (web reading) and the writer (changing records) in the `predefined_agents` list of its `subagents`. Java and PHP spell the list `predefinedAgents`; C# and Go use `PredefinedAgents` and `Subagents`.

All three agents share the sandbox, its files, and the vault credentials, so the split separates only their tools and conversations. To keep the browsing side away from the booking credential, use two sessions with separate environments and vaults. The application then passes only fixed fields, such as an order ID, from one session to the other.